A venture investor studying an AI spreadsheet startup has a blunt question: if the company runs on someone else's model, what has it built that is its own?

For Crunched, the AI Excel analyst built on Claude, Anthropic's case study points to a context searching and management system and calls it the company's core differentiator. Crunched built the system before Claude Sonnet 4.5. Its job is to gather precisely the right information for each task, which lets Crunched operate accurately on workbooks of any size. That matters because Crunched has to handle complex models with 50+ tabs and thousands of formulas. The case study says Claude Sonnet 4.5 then dramatically extended what this existing system could do.